**Q: Odd one: listing project tag keys works through the `ant` CLI, but my hand-written HTTP request to the same URL gets a 404. The path is definitely right. What am I missing?**

Most likely the beta header. Every request to List Project Tag Keys (`GET /v1/organizations/apps/project_tag_keys`) must include it, and a request without it returns `404`. The SDKs and the `ant` CLI send the header automatically, which explains why the CLI succeeds while your raw request fails. Add this line to your request:

```
anthropic-beta: ce-project-tags-2026-10-09
```

The header is required because the Admin API for project tags is in beta for eligible Claude Enterprise organizations. A `404` also comes back when the organization doesn't have access to project tags, but your working CLI call suggests that yours does.